**Q: I keep seeing two completely different code samples for computer use with Claude. Are they the same thing? Can I combine bits of each?**

They are two separate request shapes for the same Claude API feature. The current one is the computer toolset, a single nameless entry that needs no beta header:

```json
{"type": "computer_toolset_20260801"}
```

The earlier one is the `computer_20251124` tool, which uses the beta `computer-use-2025-11-24` and an entry with `name: "computer"` plus display dimensions.

Combining them doesn't work, because the two forms can't share a request. Each request carries one or the other. The earlier tool works only on the models and platforms that still offer it; Claude Opus 5.6 and Claude Sonnet 5.6, for example, return a 400 for it. For new code, follow the toolset samples.